So that no family travels to a pantry and finds it shut, Mid-Ohio Food Collective intended to have Claude check opening hours by going straight to the agencies. The food bank, which makes the FreshTrak pantry platform, meant to build this on the Claude Developer Platform. At the time of Anthropic's case study the work was still a plan rather than a live capability, and it went by the name agentic verification.